A meetup organizer wants to plan next season's evening events around what local developers need, and she would like to hear how organizers in other countries read their own scenes. She is after reports from people on the ground more than broad industry commentary.

The Code with Claude session "Same model, three different worlds: Japan, India, Australia" was billed as that kind of comparison. Three builders who anchor their local Claude communities were to compare "ground truth from their scenes" along four lines: who is actually building, what is taking off in each region, what is still missing, and what should get built next. The reason for setting the three side by side, in Anthropic's description, is that Claude is the same in Tokyo, Mumbai and Melbourne while the things built with it differ completely.